An IT administrator at a materials institute used to look after a separate research app for the scientists, and he assumes that his old configuration will apply now that the tool lives inside Claude.

With Claude Science (beta) in Claude, members use it in the same place as their other Claude work, and he no longer manages a separate app. Some settings from the standalone Claude Science app don't carry over, so he should review his Claude settings before turning it on. Some features, like searching scientific databases and connecting to remote compute, may not be available for his organization.

The standard path starts with two steps: turning on **Chat and Cowork unified**, then selecting **Set up** in **Organization settings > Claude Science**. Organizations with zero data retention for Claude Code follow separate steps in place of those two. Organizations with HIPAA compliance enabled start with their own steps.